# Code review: an async handler after the move to `anthropic` 1.x

A pull request upgrades a Python service from `anthropic` 0.x to 1.x and contains this code, where `client` is an `AsyncAnthropic` instance:

```python
from anthropic._legacy_response import LegacyAPIResponse

raw: LegacyAPIResponse = await client.messages.with_raw_response.create(...)
print(await raw.headers["request-id"], raw.text)
message = raw.parse()
```

**Comment 1, the import.** `.with_raw_response` no longer yields `LegacyAPIResponse`. Imports and annotations of `anthropic._legacy_response.LegacyAPIResponse` should name `anthropic.APIResponse` for sync clients or `anthropic.AsyncAPIResponse` for async ones. The client here is `AsyncAnthropic`, and the `create(...)` call is itself awaited, so the async class is correct. The client decides this; the kind of function that encloses the call is not enough evidence.

**Comment 2, the headers.** Remove the `await` before `raw.headers`. Headers remain a plain attribute in 1.x, like `.status_code`, `.url`, `.request_id`, `.retries_taken`, `.http_response` and `.elapsed`. None of them is awaited on either class.

**Comment 3, the body text.** `raw.text` was an attribute in 0.x. It is a method now, and on the async class a coroutine, so write `await raw.text()`.

**Comment 4, parsing.** `raw.parse()` needs `await` on an async client, or `message` holds a coroutine instead of the parsed message.

The corrected version:

```python
from anthropic import AsyncAPIResponse

raw: AsyncAPIResponse = await client.messages.with_raw_response.create(...)
print(raw.headers["request-id"], await raw.text())
message = await raw.parse()
```

Two awaits were added for body reads, and one was removed from the metadata access.